# How to check whether the Compliance API is enabled for your organization

The Claude API reports this through Get Compliance Settings, an endpoint in the beta organization group.

**Step 1: send the request.** Put your key in the `ANTHROPIC_API_KEY` environment variable and pass it as a bearer token.

```bash
curl https://api.anthropic.com/v1/organizations/compliance_settings \
    -H 'anthropic-version: 2026-10-21' \
    -H "Authorization: Bearer $ANTHROPIC_API_KEY"
```

**Step 2: decide whether you need beta features.** The endpoint takes two optional headers. One is `anthropic-version`, a string, shown above. The other is `anthropic-beta`, an array of AnthropicBeta values. Including `efs-2026-10-01` in `anthropic-beta` gives you the endpoint's beta features, which are additional parameters, accepted values and response fields. To use them, add `-H 'anthropic-beta: efs-2026-10-01'` to the command.

**Step 3: read the body.** A 200 response can look like this:

```json
{
  "state": {
    "type": "enabled"
  },
  "type": "compliance_settings",
  "access_transparency": {
    "type": "disabled"
  }
}
```

**Step 4: look inside `state`.** The answer is the `type` key nested in the `state` object. A value of `"enabled"` means that the Compliance API is on for the organization, and `"disabled"` means that it is off. In the body above, the Compliance API is enabled.

Neither `state` nor `access_transparency` is a plain string or a boolean. Each is an object that carries its value under `type`. The `access_transparency` object appears only when the request sends the `efs-2026-10-01` beta value and Access Transparency is available to the organization.